When a slide depends on numbers just worked out in Excel, or an Outlook reply depends on what a Word memo says, the context can travel along with the request. Keeping it in one continuous Claude conversation that spans the apps is a capability of Claude for Microsoft 365, Anthropic's add-in that runs inside Word, Excel, PowerPoint and Outlook.